Conversations in a warehouse operations assistant on Claude Fable 5.2 start failing with 400s after a deploy, or after a supervisor reopens yesterday's session. The code that builds requests looks unchanged, so the developer is unsure where to look.

This pattern fits the preserved-thinking check, which requires `system`, `tools` and earlier `messages` to match what produced each replayed `thinking` block. Many code paths can change those parts between requests, and each needs inspecting:

- the request builder
- compaction or truncation
- reminder or context injection
- media handling
- persistence and resume, meaning anything that re-reads the conversation from a store and re-renders it
- process restart and deploy
- plugin or MCP connection
- sub-agent transcripts
- model switching

For these symptoms, the deploy path and the resume path are the first candidates, but the audit should cover the whole list.